Before saving each turn of a conversation, a screenwriting assistant tidies Claude's response. The developer's cleanup function trims trailing newlines and shortens the little status lines it finds in the thinking blocks, on the theory that they were only decoration for the waiting screen. The saved history is later sent with the next Messages API request.

Those lines are thinking titles, a beta feature enabled with `"display": "titles"` and the `thinking-display-titles-2026-12-01` beta on a streamed request. Titles sit where the summary would be in a thinking block, and the block works like any other `thinking` block.

The usual rules for sending thinking blocks back apply, so the blocks should be returned unchanged. The cleanup function should leave them alone. If the interface needs trimmed text, it can format a separate copy of the title for display.